**Semantic and lexical search as complements**

Semantic search and lexical search have complementary strengths in a RAG (retrieval-augmented generation) pipeline. Semantic search understands context and meaning. Lexical search, such as BM25 (Best Match 25), ensures that exact term matches are not missed. Claude Academy's course "Building with the Claude API" combines the two to create a more robust search system, one that handles both conceptual queries and specific lookups.